**Q: I've been using Anthropic's clinical-trial-protocol skill and believe Step 3 won't go ahead unless the protocol foundation from Step 2 is done. Do I have that right?**

You do. Step 3 of the clinical-trial-protocol skill in Anthropic's anthropics/healthcare repository tells Claude to show an error if `step_2_status` is not "completed", asking the user to complete Step 2 first. A separate error covers a missing foundation file:

```
Error: Protocol foundation file not found.
Expected: waypoints/02_protocol_foundation.md

Please run Step 2 first to create the protocol foundation.
```

The skill also handles a user who declines the intervention details. In that case the message says they were skipped at the user's request, Step 3 is not completed, and the user can return to it later if needed.